**Entry cell: location and rationale**

The entry cell is the first configuration tested in a Claude model × effort staircase walk. With tiers in rows and effort rising across columns, it is the top-left corner: the highest cost-plausible new-generation tier at low effort. No other corner gives an unambiguous walk. Here a pass against the quality floor prunes in one direction and a fail prunes in the other. At the bottom-left corner, a fail leaves two uphill directions, a higher tier or a higher effort, with no way to choose short of probing both.